**OK, I added `WithRawResponse` to my call in the Anthropic C# SDK. Which properties do I read on the object I get back?**

Three of them carry the HTTP-level details. `StatusCode` holds the HTTP status, `Headers` holds the response headers, and `RawMessage` gives you the raw `HttpResponseMessage`:

```csharp
using Anthropic;
using Anthropic.Models.Messages;

AnthropicClient client = new();

MessageCreateParams parameters = new()
{
    MaxTokens = 1024,
    Messages = [new UserMessageParam { Content = "Name three prime numbers" }],
    Model = Model.ClaudeOpus5_6,
};

var response = await client.WithRawResponse.Messages.Create(parameters);
var statusCode = response.StatusCode;
var headers = response.Headers;
var rawMessage = response.RawMessage;
```

`WithRawResponse` is the prefix that the SDK accepts on any HTTP method call on a client or service, so the same approach works beyond `Messages.Create`. When you only need the status or the headers, the first two properties provide them directly.